**Using the Asana plugin with natural language**

The Asana plugin for Claude Code is used in natural language once an Asana account is connected. Its marketplace listing suggests four example prompts:

- "Find all my incomplete tasks due this week"
- "Create a new task in the Marketing project assigned to me"
- "List all sections in the Product Launch project"
- "Show me the status of the Q2 Planning project"